**Q: I juggle a lot of matters. Where does /claim-chart save its charts, and what keeps one from landing in the wrong matter?**

The location depends on whether matter workspaces are enabled and a matter is active. If both are true, the /claim-chart skill (litigation-legal plugin, Anthropic's claude-for-legal repository) writes to:

```
~/.claude/plugins/config/claude-for-legal/litigation-legal/matters/<matter-slug>/claim-charts/
```

Otherwise it writes to:

```
~/.claude/plugins/config/claude-for-legal/litigation-legal/claim-charts/
```

Claude is told to surface the path so you can see where the files went, and to append a one-line entry to the active matter's `history.md`. To guard against mix-ups, the skill's matter workspace check has Claude confirm the active matter before writing, with the rule "Never write matter A's chart into matter B's folder."